Priya leads a small support team at a software company and spends most of her day in a terminal working with Claude Code. She wants to check what customers are writing in about without switching to another window each time. The Intercom plugin, listed in the Claude marketplace, covers this need. It is an Intercom integration for Claude Code that connects an Intercom workspace to Claude Code and gives real-time access to customer support data from the terminal. Once her workspace is connected, Priya can search conversations, analyze support patterns, look up contacts and companies, and generate comprehensive customer profiles. The same plugin can also install the Intercom Messenger, by generating code that adds the Intercom chat widget to an app.